**If I run `/autofix-pr` in Claude Code, will it act on every reviewer comment? I only want the mechanical failures handled.**

With no prompt, expect broad coverage. `/autofix-pr` spawns a cloud session that watches your current branch's PR, and by default that session is told to fix every CI failure and every review comment. To change that, pass a prompt after the command, which gives the session different instructions:

```
/autofix-pr only fix lint and type errors
```

That example tells the cloud session to stick to lint and type errors. Either form requires the `gh` CLI and access to cloud sessions.